`tool_search_tool_regex_20251119` and `tool_search_tool_bm25_20251119` are the two variants of Claude Platform's tool search tool, which lets Claude 4.5 and later models find tools in a catalog and load them on demand. They differ in how Claude phrases a search. Under the Regex variant, Claude constructs regex patterns. Under the BM25 variant, Claude writes natural language queries. Each is declared as an entry in the request's `tools` list:

```json
{
  "type": "tool_search_tool_regex_20251119",
  "name": "tool_search_tool_regex"
}
```

```json
{
  "type": "tool_search_tool_bm25_20251119",
  "name": "tool_search_tool_bm25"
}
```